# Decision Guide: Placing a Field in ASM Output

The instrument-data-to-allotrope skill, part of the bio-research plugin in the GitHub repository anthropics/knowledge-work-plugins, includes a Field Classification Guide for mapping raw instrument output to the Allotrope Simple Model (ASM). ASM groups related fields in nested documents, and the guide's nesting-decision quick reference settles where a field belongs by asking what the field is about. It recognizes four answers: the sample being measured, instrument settings, a measurement value, or a transfer operation type.

**If the field is about the sample being measured**, it goes in the `sample document`. Sample ID, name and batch are placed there directly. A well position becomes the sample document's `location identifier`, and a plate barcode becomes its `well plate identifier`. Source and destination locations also live in the sample document, written with prefixes.

**If the field is an instrument setting**, one more question follows: is the setting standard or vendor-specific? Standard settings belong in the `device control aggregate document`, which records how the instrument operated. Vendor-specific settings belong in the `custom information document`, which holds non-standard fields that do not map to ASM terms.

**If the field is a measurement value**, such as absorbance or volume, it needs no wrapper. The guide puts it directly on the measurement document.

**If the field is a transfer operation type**, the guide gives it no destination of its own and has the operations paired into one measurement.

The guide's example of correct nesting shows the first and third answers together. The sample fields are wrapped, while absorbance stays at the measurement level:

```json
{
  "measurement identifier": "TEST_001",
  "sample document": {
    "sample identifier": "Sample_A",
    "location identifier": "A1",
    "well plate identifier": "96WP001"
  },
  "absorbance": {"value": 0.5, "unit": "(unitless)"}
}
```